`Your work changes files that can run code or set rules elsewhere` is a message from `/ship`, the Claude Code command that opens a pull request. It appears for a changed file that configures git, CI, or a coding agent, such as `.gitignore`, and `/ship` doesn't make the commit. Commit your work yourself, on a branch other than the default branch, and then run `/ship` again with the same arguments.